**The `auth` hash of a credential update (Claude Managed Agents, Ruby SDK)**

`auth`, when sent to `client.beta.vaults.credentials.update`, carries the new token values for a credential kept in a Claude Managed Agents vault. It states `type: "mcp_oauth"` again, then the new `access_token`, the new `expires_at` and a `refresh` hash with the new `refresh_token`. The Ruby rotation below, typical after a token refresh, leaves out `mcp_server_url`, `token_endpoint`, `client_id`, `scope` and `token_endpoint_auth`.

```ruby
client.beta.vaults.credentials.update(
  credential.id,
  vault_id: vault.id,
  auth: {
    type: "mcp_oauth",
    access_token: "xoxp-new-...",
    expires_at: "2026-05-15T00:00:00Z",
    refresh: {refresh_token: "xoxe-1-new-..."}
  }
)
```